**Same limit, different result counts in Python and `ant`**

*Claude Enterprise, Admin API. `limit=20` in my Python loop prints everybody; `--limit 20` in the CLI stops at 20 members. Which one is broken?*

Both are behaving as designed. In the SDK, `limit` is the page size, and iterating over the results fetches more pages automatically:

```python
client = anthropic.Anthropic()

for user in client.organization.users.list(limit=20):
    print(user.email)  # continues past the first 20
```

In the `ant` CLI, the meaning of `--limit` depends on the list. For member and invite lists it sets the total number of results. For group and role lists it sets the page size.